Sophie maintains a queue that paces a translation service's calls to Claude. The per-minute ceiling is hard-coded in a config file, and nobody recalls who typed it in.

She can read the configured numbers from List Organization Rate Limits, the Claude API's beta organization endpoint `GET /v1/organizations/rate_limits`. Each entry has a `limits` field, an array of `BetaOrganizationRateLimitValue` objects. Every object pairs a `type` string, which names the limiter, with a numeric `value`, which is the configured limit for that limiter. Two example types are `requests_per_minute` and `input_tokens_per_minute_cache_aware`. One object, with a placeholder number, has this shape:

```json
{
  "type": "requests_per_minute",
  "value": 0
}
```

Sophie's queue finds the entry for its model, looks through `limits` for the `type` it needs, and reads `value`. Those two type names are only examples, so her code allows for other strings.